The standard per-user authorization model of the Model Context Protocol (MCP), in which each user authorizes an MCP client for each MCP server, causes four problems in enterprises. First, employees have to understand the authorization details of every MCP server their organization uses. Second, security teams can't enforce consistent access policies. Third, onboarding requires new employees to authorize dozens of services manually. Fourth, offboarding requires revoking access across every service individually. The Enterprise-Managed Authorization extension exists to solve these problems.